**What state is the workspace in after an attach error?**

Everything normally stays as it was when an Admin API request to attach your bucket fails with one of the documented attach codes. The exception under Enterprise Frontier Safeguards (EFS, in beta) is a `message` that lists saved changes, because those changes did go through. To learn the cause, look at the code itself. For example, `storage_profile_mismatch` means that the bucket and the workspace must have the same user profile, or both have none. The code appears in `error.details.error_code`.